Removing the last domain from a web tool filter in Claude Managed Agents should remove the field too. A list with zero entries is invalid and fails with 400 `invalid_request_error` on agent create or update, and on a session create or update that supplies `tools`. Valid lists have between 1 and 64 unique domains of 1 to 255 characters. For a `web_fetch` or `web_search` tool without its own domain restriction, send `null` or omit `allowed_domains` and `blocked_domains`, as here:

```json
{
  "type": "web_fetch",
  "name": "web_fetch",
  "enabled": true
}
```